A data analyst at a furniture retailer has exported hundreds of customer questions and ideal answers as one big JSON array, and wants to train Claude on them through Amazon Bedrock. The file needs reshaping first. The Claude Cookbook's August 2024 tutorial on finetuning Claude 3 Haiku states that a Bedrock finetuning dataset must be JSONL, which is a file holding a separate JSON object on every line.

Each object follows this structure, written on a single line in the file:

```
{"system": "<optional_system_message>", "messages": [{"role": "user", "content": "user message"}, {"role": "assistant", "content": "assistant response"}, ...]}
```

For the analyst, each customer question becomes the `content` of a "user" message and its ideal answer becomes the `content` of an "assistant" message. Longer conversations continue with further alternating messages in the same `messages` list.